The `message_start` event carries the full `diagnostics` field when a Claude API response is streamed with cache diagnostics, the feature that reports where consecutive prompts diverged. In the Python SDK, the field is readable on the final message. Here `r1` is the previous response and `SYSTEM` is its system prompt.

```python
with client.beta.messages.stream(
    model="claude-opus-5-6",
    max_tokens=1024,
    cache_control={"type": "ephemeral"},
    system=SYSTEM,
    messages=[
        {"role": "user", "content": "Summarize section 1."},
        {"role": "assistant", "content": r1.content},
        {"role": "user", "content": "Now summarize section 2."},
    ],
    diagnostics={"previous_message_id": r1.id},
) as stream:
    for text in stream.text_stream:
        print(text, end="", flush=True)
    r2 = stream.get_final_message()

diagnostics = r2.diagnostics
```